**Moving expertise from one person to the whole team in Claude Cowork**

A team's method for analyzing equities or handling contracts can live with just one colleague. Claude Cowork offers a way to make that know-how installable: once it is packaged, any teammate who installs the package works with a Claude that knows the team's approach. The package is a plugin, a set of skills built around a job, and it carries the expertise to whoever installs it.